**An example ownership message for Claude Tag**

An ownership message in Claude Tag tells Claude the goal, what it owns and what it escalates. For a launch, it can read:

"The goal: we launch on October 14 with no open blockers. You own keeping us unblocked until then. Read the tracker and these channels. When something is stuck, find out whether we need information or a decision. Get the information yourself. Bring me anything about scope, timeline, or a real trade-off, grouped twice a week."